**When Claude reads a connected calendar**

Yuki, a graduate student, connected Google Calendar to Claude to track seminars. Most of her conversations are about statistics homework, and she is curious whether Claude looks at her schedule during those too, or in the background.

With the Google Calendar connector, Claude reads her calendar only when her request calls for it. "What meetings do I have tomorrow?" calls for it, while a question about regression doesn't. There are two exceptions:

* **Claude Duet** checks her connected apps every few hours.
* **Claude Meetings**, which is in beta, also uses her Google Calendar connection and works differently.

When a request does call for the calendar, Claude reads it without asking by default once the connector is connected, and it retrieves the minimum information needed to answer.